Wrapping an MCP server as custom tools is a Claude Managed Agents (beta) pattern for self-hosted sandboxes. Custom tools are tools that your own code runs. In this pattern, your sandbox worker acts as the Model Context Protocol (MCP) client, and you declare each of the server's tools on the agent as a custom tool. It takes the place of the MCP connector when only your own network can reach the server. The server needs no inbound connectivity from outside your network.